**Decision guide: where to set OpenTelemetry options in the Anthropic PHP SDK**

Tracing settings for Claude API calls in PHP live at two levels. The `openTelemetry` argument of the `Anthropic\Client` constructor applies to one client, and the `openTelemetry` key in `requestOptions` applies to one call. Pick the level by asking how far the setting should reach. In the examples, `$tracerProvider` is an OpenTelemetry tracer provider, the object that creates spans (timed records of operations).

*This client should report through a particular tracer provider.* Put the provider under the `tracerProvider` key:

```php
$client = new Client(openTelemetry: ['tracerProvider' => $tracerProvider]);
```

*The spans should record content.* Add a `traces` array whose `contentMode` is `'content'`. It sits next to `tracerProvider` in the same option:

```php
$client = new Client(
    openTelemetry: ['tracerProvider' => $tracerProvider, 'traces' => ['contentMode' => 'content']],
);
```

*One client should emit no spans.* Pass `false` in place of an array:

```php
$quietClient = new Client(openTelemetry: false);
```

*A single request belongs to a known conversation.* Set `conversationId` in the request options of that call:

```php
$message = $client->messages->create(
    maxTokens: 1024,
    messages: [['role' => 'user', 'content' => 'Hello, Claude']],
    model: 'claude-opus-5-6',
    requestOptions: ['openTelemetry' => ['conversationId' => 'conv_42']],
);
```

The first three choices are made when the client is constructed. The fourth is written into an individual `messages->create` call, here one to `claude-opus-5-6` tagged with `conv_42`.